Before adding a feature, a developer at a piano-tuning business checks the project's dependencies. The plan is to upload instrument service manuals so that technicians can ask Claude about them from the field, and the Java project has pinned an older Claude SDK release since it was first written.

The version matters. The Claude Files API, which stores a file and returns an ID for use in messages, is out of beta and is reached through `client.files()` with no beta header. That form needs Java SDK 2.56.0 or later, so a project pinned below 2.56.0 has to raise its dependency first. After the upgrade, the upload looks like this:

```java
import com.anthropic.models.files.FileMetadata;
import com.anthropic.models.files.FileUploadParams;
import java.nio.file.Paths;

FileMetadata manual = client.files().upload(
    FileUploadParams.builder()
        .file(Paths.get("/path/to/manual.pdf"))
        .build());
```

`manual.id()` then identifies the manual in later messages.